**Building a shopping agent or merchant agent in Python**

A team that wants to create a shopping agent, or a merchant agent, with the Python Claude Agent SDK does not have to begin with an empty project. A complete project is available to fork for exactly these two cases, and the team builds its own agent from that copy. The project to start from is the Claude for commerce reference implementation.